Automatic prompt caching, enabled with a top-level `cache_control` field in the Claude Messages API, has a fallback for requests whose last block is not eligible as a breakpoint target. The system silently walks backward through the blocks until it reaches the nearest eligible one and uses that. When it finds no eligible block at all, caching is skipped.